**`CLAUDE_CODE_PLUGIN_KEEP_MARKETPLACE_ON_FAILURE`**

`CLAUDE_CODE_PLUGIN_KEEP_MARKETPLACE_ON_FAILURE`, set to `1`, tells Claude Code to skip re-cloning a plugin marketplace (a catalog it installs plugins from) and keep using the existing checkout when the git host is unreachable. The skip applies only to a checkout that already contains `.claude-plugin/marketplace.json`. A marketplace that was never cloned, or whose clone stopped partway, still gets the clone attempt, so add it once while online.

```bash
# Bash or Zsh
export CLAUDE_CODE_PLUGIN_KEEP_MARKETPLACE_ON_FAILURE=1
```

```powershell
# PowerShell
$env:CLAUDE_CODE_PLUGIN_KEEP_MARKETPLACE_ON_FAILURE = "1"
```